An internal tools lead at an auction company cannot persuade one cautious team to use the assistant he built. They keep asking whether it will still exist next year.

Carvana's wholesale platform team raised the same objection. According to Anthropic's case study on the online car retailer, the team declined to adopt Carvana's homegrown Slack bots because it was uncertain how long they would be supported, or whether another migration would soon follow. That team later came to rely on Claude Tag, Anthropic's managed agent in Slack, in production. One of its jobs is finding a vehicle's status in an internal system: Claude Tag runs the vehicle's VIN through Carvana's data warehouse to trace where the vehicle is in the process and what state it is in.